**"Messages not appearing in Team Chat"**

"Messages not appearing in Team Chat" has three common causes, according to the troubleshooting guide in the team-chat skill of the Zoom plugin for Claude (anthropics/knowledge-work-plugins): a wrong `to_jid`, a missing `account_id`, and an incorrect content format. The `to_jid` value should be the `toJid` from the webhook payload:

```javascript
// Use toJid from webhook payload
await sendMessage(payload.toJid, accountId, content);
```

The `account_id` field is required for chatbot messages and goes alongside `robot_jid` and `to_jid`:

```javascript
{
  "account_id": process.env.ZOOM_ACCOUNT_ID,  // Don't forget!
  "robot_jid": process.env.ZOOM_BOT_JID,
  "to_jid": toJid
}
```